How can a request to Claude Haiku 5.5 run out of schema budget when no individual tool has more than six fields left out of `required`? The fields are added up across the whole request, covering both JSON output schemas and the schemas of tools marked `strict: true`. Six such fields in each of four strict tools make 24, which is the ceiling. This ceiling is the optional parameters limit of structured outputs, and it applies to Claude Mythos Preview and to all models at version 5.5 or below.